Editors at a camera review site want a comparison written from several finished lens reviews. They also want to confirm, with text they know by heart, that each claim points to the right review.

No lookup tool is needed. The Messages API accepts `search_result` blocks (your content with a source and title) at the top level of a user message. That placement suits processing multiple results at once and testing citation behavior with known content. In the Python SDK:

```python
client = Anthropic()
reviews = [
    ("https://example.com/35mm", "35mm Review", "Sharp wide open."),
    ("https://example.com/50mm", "50mm Review", "Light and compact."),
]
blocks = [
    {
        "type": "search_result",
        "source": url,
        "title": title,
        "content": [{"type": "text", "text": text}],
        "citations": {"enabled": True},
    }
    for url, title, text in reviews
]
response = client.messages.create(
    model="claude-opus-5-6",
    max_tokens=1024,
    messages=[{
        "role": "user",
        "content": blocks + [{"type": "text", "text": "Compare these lenses."}],
    }],
)
```

Each citation's `search_result_index` follows request order, starting at 0, so editors can check it against the list. Managed Agents doesn't accept this placement.